**Q: I've just installed the TRES Finance plugin for Claude Code. When it suggests rollup rules, how does it decide which ones are worth proposing?**

The `tres-rollup-rules` skill, which proposes rules that consolidate repetitive sub-transactions into one entry per interval, tells Claude to weigh five criteria:

1. Coverage: each rule should claim a meaningful share of its group.
2. A discriminating filter, added when useful and not required.
3. The interval, daily or monthly.
4. Existing rules, so that live coverage isn't duplicated.
5. Overlap between rules, which is treated as a soft concern.

For every candidate, the skill also has Claude note why that particular combination was chosen.